# Capacity planning exercise: three jobs, one Compliance API budget

A team runs three scheduled jobs against Claude Platform's Compliance API. The shared limit is 600 requests per minute for the parent organization, across all keys under it and all `/v1/compliance/*` endpoints. (A standalone Claude Console organization has that budget for itself.) The job rates below are illustrative.

| Job | Workers | Requests/min each | Total |
| --- | --- | --- | --- |
| Activity Feed polling | 4 | 60 | 240 |
| Local session reads | 2 | 90 | 180 |
| Remote session list, `order_by=updated_at` | 1 | 50 | 50 |

**Step 1: add everything.** The sum is 470. A scheduled Activity Feed poller has to keep the aggregate under the shared limit, counting every key, linked organization and concurrent worker. Each worker should also read `anthropic-ratelimit-requests-remaining` and ease off before the budget is gone.

**Step 2: look for extra limits.** Four kinds of request face one: remote session endpoints (a second request budget), the remote session list with `order_by=updated_at` (a lower limit), the Security posture endpoint (its own lower limit), and project and file deletes in the new projects experience (a delete budget). Local session endpoints count against the shared limit alone, so row two is finished.

**Step 3: revisit row three.** Once the shared limit admits such a request, it also counts against the lower limit for that order. Its `anthropic-ratelimit-requests-*` headers show whichever of those two limits refused it, or else the one with fewer requests left.

**Step 4: count failures.** A missing or unrecognized key, or a Claude API key used where a Compliance Access Key or Admin API key belongs, is rejected ahead of the rate limiter at no cost. A valid key lacking the required scope burns one unit per 403, except on Security posture.